**Our Bedrock gateway needs its own token. Now that I'm passing one, I can drop the skip-auth flag from my Claude Code setup, right?**

Keep it. For an LLM gateway (your organization's proxy) in front of Amazon Bedrock, Google Cloud's Agent Platform, or Claude Platform on AWS, the token goes in `ANTHROPIC_AUTH_TOKEN`, and Claude Code delivers it as an `Authorization: Bearer` header. A credential that uses another scheme or header belongs in `ANTHROPIC_CUSTOM_HEADERS`, written as `Name: Value`.

In both cases the provider's skip-auth variable, which stops Claude Code from signing requests with cloud credentials, has to stay set. For Bedrock that is `CLAUDE_CODE_SKIP_BEDROCK_AUTH=1`. Without it, Claude Code strips any `Authorization` header that would come from `ANTHROPIC_AUTH_TOKEN`, `ANTHROPIC_CUSTOM_HEADERS`, or an `apiKeyHelper` (a command that fetches the credential).